To find the Batch API classes in the Claude API Java SDK, start at the non-beta messages package, `com.anthropic.models.messages`, and go down one level. The subpackage there is `com.anthropic.models.messages.batches`. It holds two classes ending in `Params`, namely `BatchCreateParams` and `BatchResultsParams`, and two beginning with `MessageBatch`, namely `MessageBatch` itself and `MessageBatchIndividualResponse`. The path contains no `beta` segment.

```java
import com.anthropic.models.messages.batches.*;
```